A primitives table, a section on v1/v2 upgrades and an eval table make up the read-back that a founder approves through AskUserQuestion before their agent is built. It is called a "CMA-shaped brief", where CMA stands for Claude Managed Agents. Throughout the conversation the founder hears the platform's own vocabulary (Outcome, Deployment, Vault, Memory store, Evals), with a plain explanation the first time each term appears. Both practices are part of the voice defined for Anthropic's launch-your-agent skill in Claude Code.